**Returning a tool's output to a Managed Agents session**

After your Python code has run a custom tool for a Claude Managed Agents session, the output has to be handed back to the session. Suppose a test runner produced the text "All 42 tests passed." You wrap that text in a content block, name the call it answers, and submit it through the beta method `client.beta.sessions.events.send`. The event type that does this is `user.custom_tool_result`.

```python
result = {
    "type": "user.custom_tool_result",
    "custom_tool_use_id": "sevt_abc123",
    "content": [{"type": "text", "text": "All 42 tests passed."}],
}
client.beta.sessions.events.send(session_id=session.id, events=[result])
```